**Calibrating risk estimates against published work**

Risk estimates for a research project can be checked against the literature. A precedent for similar work lowers technical risk, and existing knowledge of the system under study informs biological risk. Benchmarks show how well the methods perform in practice, and successes on related problems add further evidence. Claude is directed to look for all four in PubMed during Phase 7 of the risk assessment skill in Anthropic's Bio-Research plugin, a phase titled Literature Validation.